December 9, 2026 is the date that Owners and Primary Owners of eligible Claude Team organizations should know. From then, the public beta of the new version of projects begins switching on by default. Those two roles can also turn it on themselves. To prevent the automatic change, one of them has to act ahead of December 9, 2026 by clicking the option labeled "Keep disabled."